**Q: I keep seeing "Bundle" in the Claude Tag part of the Claude API. What is it, in plain terms?**

A Claude Tag Bundle is a named set of access that Claude can use in a Slack channel or a Slack workspace. It groups five kinds of things under one name: connectors, Plugins, repositories, credentials, and domains. In the Claude API's beta organization endpoints, a Bundle is represented by the `BetaClaudeTagBundle` object, and each Bundle has an identifier that starts with `capp_`. When you want to look at one Bundle, you fetch it with `GET /v1/organizations/claude_tag/bundles/{bundle_id}`.